**Reviewing a PR that adds refusal retries next to our resume logic**

*A colleague added the fallback middleware to a client in a service that uses Resumable Messages. What should I look for before approving?*

Look for two things, because either one rules the middleware out. The first is `resumption` turned on. The second is the automatic resume in the SDK helpers. Client-side fallback, the beta SDK middleware that retries a refused Claude Messages API request on other models, can't be combined with either of these Resumable Messages setups. The middleware is set once on the client and covers every request that client sends, so check all the calls that go through it, and not only the ones that the pull request touches.